A front-end freelancer needs to color the command words and the quoted text values in a displayed database query, and she wants exact patterns to start from.

The example code in the data-explorer template of the Playground plugin for Claude Code supplies both. That template guides playgrounds, single-file HTML explorers, about data and query building. SQL keywords are highlighted with this call:

```javascript
.replace(/\b(SELECT|FROM|WHERE|JOIN|ON|GROUP BY|ORDER BY|LIMIT)\b/g, '<span class="kw">$1</span>')
```

It matches eight keywords as whole words and wraps the captured keyword, `$1`, in a span of class `kw`. Single-quoted string literals are handled by another call:

```javascript
.replace(/'[^']*'/g, '<span class="str">$&</span>')
```

This pattern matches an opening single quote, any characters other than a single quote, and a closing quote. The whole match, `$&`, goes into a span of class `str`. In the template's `renderPreview()` function, both calls are chained on the `sql` string, with a call for table names between them.